**I see "Makebox" mentioned with the Order Management for Etsy plugin. Is that one of its skills?**

No, Makebox is the connector that comes with the plugin. Order Management for Etsy, a plugin in the Claude marketplace for handling Etsy orders in chat, lists Makebox among its included parts and says that it connects to `mcp.makebox.ai`. The skills are listed separately from Makebox and carry task names, such as `add-tracking` for tracking numbers and `packing-list` for packing and production lists. If you need the address that the connector uses, `mcp.makebox.ai` is the one given in the plugin's listing.